**Q: So I'm running a Zoom Probe SDK diagnostic and I'd love to keep all the intermediate numbers, not just the end result. How does the Zoom plugin's example handle that?**

It keeps both. In the Comprehensive Network Diagnostic Pattern example from the Zoom plugin in Anthropic's knowledge-work-plugins repository, the function `runComprehensiveDiagnostic()` creates an empty array named `statsHistory`. Each time the callback given to `startToDiagnose` receives a `stats` object, the function pushes it into that array. Once the awaited call resolves to the final report, the function returns the two together:

```javascript
const statsHistory = [];

const report = await prober.startToDiagnose(jsUrl, wasmUrl, config, (stats) => {
  statsHistory.push(stats);
});

return {
  report,
  statsHistory,
};
```

The caller therefore gets `report`, the final result, and `statsHistory`, the stats collected along the way.